Due diligence on a company is stronger when its statements cite the company's filings, and the same is true of earnings analysis and of output from financial research agents. Grounding such work in cited primary sources got easier on the Claude Platform on May 18, 2026, thanks to richer SEC filing data. The tool that began returning this data was the web search tool.